**`search_meetings` on the Zoom MCP server**

`search_meetings` is a tool on the Zoom MCP server, Zoom's hosted Model Context Protocol surface. The zoom-mcp skill in the Zoom plugin for Claude says it "is not just a title filter" and describes it as a semantic retrieval path over meeting content, recap-linked assets and recording-linked artifacts. The skill names two useful result families: recap-oriented results, which carry AI summaries and linked assets, and recording-oriented results, which serve post-meeting content retrieval.